A new eval for a Claude app will not start until a person has signed off on its harness. With the Claude API skill's eval runner scaffold, `runner-scaffold.mjs`, the sign is a first run that exits 2. Signing off stores a sha of three things: the runner file, `_state.json.harness_paths`, and a lockfile if one sits next to the runner or in the directory the run starts from. The user, never the agent, does this by running the script once with `--approve-harness`, which clears the harness-integrity gate.